# Worked Example: Acting on a Competitive Brief

Suppose a marketer at Acme, a hypothetical campaign management vendor, has received a brief produced with the competitive-brief skill from Anthropic's marketing plugin (repository anthropics/knowledge-work-plugins). The skill directs Claude to follow the brief with four offers: a battlecard for the sales team, messaging that exploits the positioning gaps identified, a deeper dive into a specific competitor, or a competitive monitoring plan.

**Category.** The marketer first weighs the skill's four category strategies. Creating a new category is for a company doing something genuinely different, which then defines and owns it; the skill rates this high risk, high reward. Reframing changes how buyers evaluate the existing category to favor one's strengths. Winning it means out-executing on recognized criteria in direct competition. Acme picks the fourth, a niche, which means owning a specific segment, use case or audience: here, mid-market SaaS marketing teams.

**Objections.** The marketer then accepts the battlecard, a one-page reference for sales and marketing teams. Its table supplies openers. When a prospect says the competitor does X too, the seller explains how Acme's approach differs. A remark that the competitor is cheaper is answered with what the price difference gets the buyer. Praise for the competitor is met with "They are strong at X. Where we differ is..."

**Landmines.** Under Landmines to Set, the card holds early questions that highlight Acme's advantages: how the prospect handles an area where the competitor is weak, how important a capability the competitor lacks is, and whether they have considered a risk Acme mitigates. Landmines to Defuse holds questions that competitors might encourage prospects to ask Acme, with prepared responses.